**Should I email our account team the moment I see "This attestation may have a comment that couldn't be loaded."?**

Start with a reload. For this message on the Security posture page in claude.ai, the first step is to reload the page and try again. Contacting your Anthropic account team comes next, if the message is still there afterward.

You can recognize this message by where it sits: on the attestation itself and inside the dialog box, where you cannot click **Attest**. The similar message about a comment the page "no longer shows for your organization" appears only after you click **Attest**, and that one does call for the account team first.

Leave the attestation uncleared. Clearing might not end the message, and it irreversibly deletes any comment on the attestation.